Reasoning for three parts of one application security platform comes from Claude: a hybrid code security engine, an agent that prioritizes vulnerabilities, and an agent that produces fixes for them. The Claude Marketplace listing for Checkmarx names these parts. The engine is Checkmarx Fusion, the prioritization agent is Triage Assist, and the fix agent is Remediation Assist.